Before choosing where a film-festival schedule assistant would call Claude, its tech lead drew up a comparison sheet with one column titled "pre-release?". Filling that column for the Anthropic Java SDK means looking at the platform backends, the classes that connect the client to each cloud.

Two of them are in beta. One is `AwsBackend`, from `com.anthropic:anthropic-java-aws`, which serves Claude Platform on AWS. The other is `GoogleCloudBackend`, from `com.anthropic:anthropic-java-google-cloud`, which serves Claude Models on Google Cloud (Anthropic managed).

The sheet needs separate rows for same-cloud neighbors, which carry no beta label: `BedrockBackend` and `BedrockMantleBackend` for Amazon Bedrock, and `VertexBackend` for the Google-managed offering. `FoundryBackend` for Microsoft Foundry is likewise not marked beta.